Resumable Messages (beta, Claude API) allows a short list of edits on the request that continues a stopped turn. Besides appending blocks and sending the resumption token, that request can change:

- `max_tokens`, `stream`, `server_timeout_minutes`, `service_tier`, `thread`
- `cache_control`, except the top-level value on a thread continue request
- `thinking.block_binding`
- authorization tokens in `mcp_servers`

All other fields, the beta headers, the user profile and the complete blocks stay the same. The exceptions are the latest `container` ID and the changes documented for use with other features and for refusals and fallback.